**"Also check the other package," typed mid-run**

That follow-up arrives while Claude's first test run is in progress as an async tool call on the Messages API. The sample Python loop can't take it without edits. Both of its waits must end on user input: the hold on an unanswered `wait` call, and the wait that follows the end of Claude's turn. The new text is kept separately from tool results and goes behind them in the next `user` message. Building that message becomes the job of `add_results`.